An agent that must call `get_thread`, `parse_messages`, `create_issue` and `link_attachment` is stitching four primitives together for one task. Anthropic says a single `create_issue_from_thread` tool beats that combination. The example illustrates a finding Anthropic shared in April 2026 about Model Context Protocol (MCP) servers: a small set of well-described tools consistently does better than an exhaustive mirror of an API. Anthropic's name for the pattern is "Group tools around intent, not endpoints," and its aim is finishing a task in a couple of calls.